**Q: I have two drafts of the same Claude prompt and my teammate and I disagree about which is better. Can testing settle that, and what else would it give us?**

Yes, this is a job for prompt evaluation, which is automated testing that produces objective metrics on a prompt's effectiveness. It lets you do three things:

- Test a prompt against expected answers.
- Compare different versions of the same prompt.
- Review outputs for errors.

The second item is your situation exactly: run both drafts through evaluation and compare their results. The other two capabilities help you see whether Claude's responses match the answers you expected and where the outputs contain mistakes.